A patent-sketch brainstorming app sells credit packs and limits how much one agent conversation can spend. When the limit is hit, the app should show a "top up to continue" prompt, without a timer that keeps checking spend.

Claude Managed Agents has a webhook for this moment, `session.budget_reached` (beta, header `managed-agents-2026-04-01`). When a session reaches its budget it pauses and sends the event. A budget's amount is in cents, so "500" means $5.

The event fires at most once for each budget value you set, so the app should store the paused state on receipt and not wait for reminders. Changing the budget arms the event again: if the customer tops up and the app moves the budget from "500" to "1000", reaching the new value can produce another `session.budget_reached`.